Picture an agent that appends a short text note next to its tool output. If the response it is answering called server tools and client tools together, that Messages API request fails with a 400 error. Claude Opus 5.6 produces such mixed responses more frequently than Claude Opus 5.5 does, which makes the mistake easier to hit after migration. The fix is to send a reply made up solely of `tool_result` blocks.